**Silence, then a complete tool input**

A streamed tool call from Claude may show no input for a while and then deliver every parameter together as the call finishes. Another may hand over its parameters individually. Both are normal on the Claude API when the tool's inputs are validated against a schema, so a stream handler can't count on incremental parameters. The feature involved is strict tool use, which a developer enables per tool with `strict: true`.